The smoke test for a farm co-op's grain-price assistant is a shell script. Its stream request worked until someone appended a parameter to get word-by-word text, and now the command trips over the URL.

That parameter is `event_deltas[]`, which turns on live previews (incremental assistant text) for a Claude Managed Agents stream connection. Bare `[]` is a glob pattern in a shell, so the brackets need protection. Either of two fixes works.

Quote the URL argument:

```
"$BASE_URL/v1/sessions/$SESSION_ID/events/stream?event_deltas[]=agent.message"
```

Or percent-encode the brackets as `%5B%5D`:

```
event_deltas%5B%5D=agent.message
```

Here `$BASE_URL` and `$SESSION_ID` are the script's own variables. The same care applies to a thread's stream, `GET /v1/sessions/{sid}/threads/{tid}/stream`, which accepts the parameter too. To preview both `agent.message` and `agent.thinking`, the script repeats the parameter, protecting the brackets each time.